A log line for an unexpected Claude API failure is more useful with the HTTP status and the request ID in it. The Go SDK supplies both values on the error it returns for non-2xx responses, but the plain `err` has to be unwrapped with `errors.As` first. After that step they are the `StatusCode` and `RequestID` fields of `*anthropic.Error`.

```go
_, err := client.Messages.New(ctx, params)
if err != nil {
    var apierr *anthropic.Error
    if errors.As(err, &apierr) {
        log.Printf("status=%v request=%v", apierr.StatusCode, apierr.RequestID)
    }
}
```